If a software change ships behind a build flag, the status banner of its project page is where that flag appears, after being looked up in the repo's feature-flag system. A design doc or spec is handled differently: the page gives a summary and a link and does not stand in for the document, and WebFetch is the tool for reading one hosted at `claude.ai/code/artifact/...`. Both instructions are part of the project-artifact skill in anthropics/claude-plugins-official.